**Keep, cut, move, or report: sorting the content of a draft Agent Skill**

A first draft of an Agent Skill is easy to get. Ask Claude to create one and it generates `SKILL.md` content with appropriate frontmatter (the metadata block) and body, because Claude models handle the Skill format and structure natively. No special system prompt or "writing skills" skill is required. The author's effort goes into sorting the content. Below, Claude A is the instance that drafts and refines the Skill, and Claude B is the instance that uses it.

**Keep** the context you supplied while solving the task with Claude A through ordinary prompting, especially what you supplied repeatedly. After a BigQuery analysis, candidates include field definitions, table names, common query patterns, and a filtering rule such as "always exclude test accounts."

**Cut** explanations Claude does not need. This is the first editing pass before testing. A suitable request is: "Remove the explanation about what win rate means - Claude already knows that."

**Move** content that is useful but badly placed. This is the second pass: "Organize this so the table schema is in a separate reference file. We might add more tables later."

**Report** content that was present but missed once Claude B started using the Skill. Give Claude A the current `SKILL.md` along with a specific account of what you observed. If Claude B skipped the test-account filter on a regional report, say exactly that, note that the Skill mentions filtering, and ask whether the rule is prominent enough.